**Connectors API availability**

The Connectors API is a beta part of the Claude API. It includes endpoints such as Get Connector Request, which retrieves the requests an organization's current members made for one directory connector. Access is limited to Claude Enterprise organizations. Two groups are excluded: Claude Platform (Claude Console) organizations, and organizations that have HIPAA readiness enabled. A Claude Enterprise organization with HIPAA readiness turned on therefore does not have the Connectors API.